**I'm an owner, and a former colleague's old chat artifact isn't under Published artifacts. Can I transfer it to myself and unshare it?**

No. That sounds like a legacy Claude artifact, the kind made in a chat and shared with "Share & copy link" on Team and Enterprise plans. Legacy artifacts aren't listed under Published artifacts in Organization settings > Artifacts. Only the creator can unshare one, and it can't be transferred.

With the creator gone, you have two routes. You can add that person back with the same email address so that they can unshare it. On Enterprise plans, you can instead permanently delete the chat it was made in through the Compliance API.